A Claude Tag pairing code can be held back until a Slack admin brings the Claude app up to date in the workspace. The admin has two ways to do that: approving the update or reinstalling the app. After either one, `@Claude connect` needs to be sent again. You know this is the situation when Claude responds to `@Claude connect` by saying that the "…installation is out of date".